The tech-news-embeddings dataset on Hugging Face supplies the knowledge base for "How to build a RAG system using Claude and MongoDB," a Claude Cookbook tutorial in Python published March 6, 2024. The dataset is split into Parquet files of roughly 45,000 data points each. The tutorial's `parquet_files` list has six URLs, 0000 through 0005, but only 0000 is active. The other five are commented out, and uncommenting them loads more data.

```python
parquet_files = [
    "https://huggingface.co/api/datasets/AIatMongoDB/tech-news-embeddings/parquet/default/train/0000.parquet",
    # "https://huggingface.co/api/datasets/AIatMongoDB/tech-news-embeddings/parquet/default/train/0001.parquet",
]
```